**My Ruby app rescues `RateLimitError` and, below it, the spend-limit error from the Claude API. The second handler never runs. I assumed the order didn't matter?**

Order matters. In Anthropic's Ruby, Java and PHP SDKs, catching a class also catches its subclasses, so the narrower class has to come first. Ruby's `RateLimitError` picks up `EnforcedSpendLimitReachedError` too:

```ruby
begin
  # Claude API call
rescue Anthropic::EnforcedSpendLimitReachedError
  # spend cap
rescue Anthropic::Errors::RateLimitError
  # other 429s
end
```

Java and PHP behave alike: `RateLimitException` also catches `EnforcedSpendLimitReachedException`. Every error code, the value in `error.details.error_code` that names one cause, gets a class of its own. For the spend cap, the full names are:

- Java: `com.anthropic.models.EnforcedSpendLimitReachedException`
- PHP: `Anthropic\EnforcedSpendLimitReachedException`
- Ruby: `Anthropic::EnforcedSpendLimitReachedError`